The Claude Console cannot create API keys for the organization behind Claude Models on Google Cloud (Anthropic managed), because that platform has no API keys at all. Its SDK clients, which are in beta (for example `AnthropicGoogleCloud` in Python and TypeScript), authenticate with a Google access token from Application Default Credentials. Three Anthropic environment variables are ignored by these clients: `ANTHROPIC_API_KEY`, `ANTHROPIC_AUTH_TOKEN` and `ANTHROPIC_BASE_URL`. Raw HTTP requests carry `Authorization: Bearer <Google access token>` and must not send `x-api-key`.